A bird-identification chat written in Python should shorten itself during long field sessions. On-demand compaction (Claude API beta) fits into its turn loop:

```python
import anthropic

client = anthropic.Anthropic()
COMPACT_AT_TOKENS = 2000
history = []
for turn, question in enumerate(QUESTIONS, start=1):
    history.append({"role": "user", "content": question})
    response = client.beta.messages.create(
        model="claude-opus-5-6",
        max_tokens=8192,
        system=SYSTEM,
        betas=["compact-2026-09-04"],
        messages=history,
    )
    history.append({"role": "assistant", "content": response.content})
    total = response.usage.input_tokens + response.usage.output_tokens
    if total > COMPACT_AT_TOKENS and turn < len(QUESTIONS):
        summary = client.beta.messages.create(
            model="claude-opus-5-6",
            max_tokens=16000,
            system=SYSTEM,
            betas=["compact-2026-09-04"],
            messages=history,
            compaction={"type": "summarize"},
        )
        if summary.stop_reason == "compaction":
            history = [{"role": "assistant", "content": summary.content}]
```

`QUESTIONS` holds the birder's messages and `SYSTEM` the system prompt. Output tokens are counted because the next request resends the reply. The summary call keeps the same model and system prompt, and it runs only when another turn remains. A limit of 2,000 is deliberately low so that a short chat compacts; a production value belongs near the real input budget.